"The test run was stopped." is the message of the `RuntimeError` that the slow `run_tests` tool raises in Anthropic's Python example of an async tool loop for the Claude Messages API. The tool raises it when its check, `if stop.wait(timeout=10):`, finds that a stop was signaled, and otherwise it returns its fixed summary after the 10 seconds. The `stop` object behind that check is a `threading.Event` shared with the rest of the program.